The operations engineer for a customer-support product writes his own small HTTP wrapper to fetch and answer the cases that Anthropic sends for review. The wrapper sets the URL and credentials, and he is deciding what else belongs in its shared defaults.

One header belongs there. The Safety Cases API, in beta and part of the Compliance API, calls for the `anthropic-version` header on every request. That includes listing Safety Cases at `/v1/compliance/review/cases`, reading one case with `GET /v1/compliance/review/cases/{case_id}`, and sending a response.

The rule is the same on all three supported platforms: the Claude API, Claude Platform on AWS, and Claude Models on Google Cloud (Anthropic managed). Credentials and base URLs differ between them, but the header does not go away. Setting `anthropic-version` once in the wrapper's defaults covers each call that it makes.